**Q: Has anyone with zero coding background built something real on Spring.new, and how far did they get alone?**

Anthropic's customer story on Spring.new gives one such example. An SVP of investor relations at a bank, who had never coded before, independently built a competitive sales system for his 20 sales representatives. He got it 90% complete before needing minimal assistance with the final integrations. Spring.new's platform builds applications from natural language prompts using Claude on Google Cloud's Vertex AI. CEO Amitay Gilboa said of this user, "This is a person that's the furthest away from technology in the organization."